`ending_at` is the exclusive end of the range in `GET /v1/organizations/analytics/user_cost_report`, the legacy Claude Enterprise per-user cost report. If it is omitted, the endpoint uses whichever is earlier: now, or `starting_at` plus 31 days. The range may cover at most 31 days. A `starting_at` or `ending_at` in the last second of a minute, such as 23:59:59, counts as the start of the next minute. The parameter becomes required when `bucket_width` is set.

```http
GET /v1/organizations/analytics/user_cost_report?starting_at=2026-03-01T00:00:00Z&ending_at=2026-04-01T00:00:00Z
```